The tier assigned to an official Model Context Protocol (MCP) SDK depends on its conformance score. That is why the MCP SDK Working Group works to have every official SDK run the conformance suite and publish the outcome, and why it reports back where test coverage falls short. Writing the tests is out of the working group's scope. The suite belongs to a separate effort, the Conformance Testing project, found at github.com/modelcontextprotocol/conformance.